Anneke built a command-line writing assistant in Python that calls Claude with `create()`. Nothing prints until the full reply is finished, and she would like the words to appear as they're written while still keeping the complete message afterward.

Streaming takes one change in the Anthropic Python SDK: call `client.messages.stream()` in place of `create()`, passing the same request arguments.

```python
with client.messages.stream(**request) as stream:
    for text in stream.text_stream:
        print(text, end="", flush=True)  # show each piece as it arrives
    message = stream.get_final_message()
```

Iterating over `stream.text_stream` yields each piece of text as it arrives, and `stream.get_final_message()` returns the finished message. If her request has thinking on and its `display` field is left at the default `"omitted"`, nothing will print until the model has finished thinking.